An engineer at an architecture firm suspects that a cleanup job removes things attached to Claude Managed Agents sessions too early. He needs to see each time something was attached, read, changed or removed.

These attachments are session resources in the Sessions API, and the Anthropic SDK and the Claude API emit an OpenTelemetry span for each resource endpoint:

| Span | Endpoint |
| --- | --- |
| `anthropic.sessions.resources.add` | `POST /v1/sessions/{session_id}/resources` |
| `anthropic.sessions.resources.list` | `GET /v1/sessions/{session_id}/resources` |
| `anthropic.sessions.resources.retrieve` | `GET /v1/sessions/{session_id}/resources/{resource_id}` |
| `anthropic.sessions.resources.update` | `POST /v1/sessions/{session_id}/resources/{resource_id}` |
| `anthropic.sessions.resources.delete` | `DELETE /v1/sessions/{session_id}/resources/{resource_id}` |

The method that attaches a resource is named `add`, not `create`. He searches for `anthropic.sessions.resources.delete` spans and uses the `anthropic.session.resource.id` attribute to match each one with the `add` span for the same resource.